**Operator's Notebook: What Keeps Running in an MCP Tunnel Test Stack**

*Background.* MCP tunnels on Claude Platform are a research preview; we requested access through https://claude.com/form/mcp-tunnels. The Docker Compose install runs the tunnel stack as hardened containers on one host, and ours is a single VM.

*Restart and shutdown.* In the reference compose file, `cloudflared` and `mcp-proxy` both have `restart: unless-stopped` and `stop_grace_period: 30s`.

*Logs.* The same two services limit their logs with `max-size: "10m"` and `max-file: "3"`.

*Link between them.* `cloudflared` runs `tunnel --no-autoupdate run --url http://localhost:8080` and expects `TUNNEL_TOKEN` in the environment. It finds the proxy on localhost because `network_mode: "service:mcp-proxy"` makes the two share a network namespace.

*Test upstream.* We appended the sample server as a service:

```yaml
hello-mcp:
  image: python:3.13-slim
  working_dir: /app
  volumes:
    - ./hello_server.py:/app/hello_server.py:ro
  command: sh -c "pip install --quiet mcp && python hello_server.py"
  restart: unless-stopped
```

It shares the restart policy, but this block has no grace period or log limits. The Python file, `mcp-tunnel/hello_server.py`, imports `MCPServer` from `mcp.server`, builds `MCPServer("hello-server")`, and exposes one tool, declared with `@mcp.tool()` as `def hello(name: str = "world") -> str`. It starts with:

```python
mcp.run(transport="streamable-http", host="0.0.0.0", port=9000, stateless_http=True)
```

*Availability.* All of these containers live on one machine. If we need more availability than that, the same configuration can be replicated across multiple hosts.